**Q: I'm new to the TRES Finance plugin for Claude Code. Could you walk me through what happens, start to finish, when I ask it to close my reconciliation gaps?**

The tres-recon-gaps skill lays out this sequence for Claude:

1. Confirm the target date for the reconciliation.
2. Optionally narrow the scope to particular assets.
3. Fetch the gap data from TRES Finance.
4. Enrich it with fiat values and on-chain balances.
5. Render an HTML dashboard in which each gap row has two copy-prompt buttons, Plug and Auto-fill.

Clicking a button copies a ready-to-paste prompt for that gap. You paste it into the chat, and Claude executes the action. Once you are done resolving gaps, the workflow ends with a data collect.